Marcus, a technical writer, likes almost everything about how Claude Code looks, except that the red used for errors clashes with his terminal background. He would prefer not to write a configuration file by hand to change one color.

Claude Code can build a custom theme interactively. Marcus runs `/theme`, goes to the end of the list, and selects **New custom theme…**. He gives the theme a name and then picks the individual color tokens that he wants to override. A token is a named color in the interface; `error`, for example, controls error messages and failures. The interactive editor shows the tokens with a live preview, so he can judge a shade before settling on it.

To revise the theme later, he highlights it in the `/theme` list and presses `Ctrl+E`, which opens it for editing.